pagesjaunes is a plugin listed in the Claude marketplace, and its stated purpose is "Find the right local professional in France". The plugin brings the search for French businesses into a Claude conversation, so the user looks for a nearby professional by talking to Claude. To install it, a user goes to the pagesjaunes listing in the marketplace and selects the button labelled "Add to Claude".